**A complete docstring for `find_available_rooms`**

`find_available_rooms` is an example tool on an MCP server for booking meeting rooms. In the MCP Python SDK its docstring becomes the description Claude reads, and the complete version has four sentences. The first states the job, the second places the tool before `book_room`, the third rules out a wrong use, and the fourth lists what comes back and what doesn't.

```python
"""Find rooms that are available for one hour and seat enough people.

Use this tool to get a valid room ID before calling book_room.
Do not use this tool to see who booked a room.
It returns each room's ID, name, and seat count but no equipment details.
"""
```